**Q: nf-core ATAC-seq gave me a low FRiP score and barely any peaks. What now?**

The nextflow-development skill's troubleshooting reference, in the bio-research plugin of Anthropic's knowledge-work-plugins repository, treats these as two separate ATAC-seq problems.

A low FRiP score calls for checking library complexity in the `plotFingerprint/` directory. The reference adds that a low score may indicate over-transposition, which it presents as a possibility and not a certain diagnosis.

When few peaks are called, it offers two options. The first, which it labels "Lower threshold", sets the q-value option to 0.1, and the second switches to broad peaks:

```bash
--macs_qvalue 0.1
--narrow_peak false
```

Passing `false` to `--narrow_peak` is what selects broad peaks.